# What a platform keeps on its own side during EFS onboarding

Much of the work in Enterprise Frontier Safeguards (EFS) onboarding leaves data with the platform, not with Anthropic. An inventory shows what is held and which rule applies to it.

**Eligibility list versions and their IDs.** Each version of Anthropic's list is downloaded once and its ID stored, and the newest version is the one a platform needs. The list becomes available after the platform is approved and accepts the EFS terms. It is confidential under the Agreement with Anthropic, limited to eligibility checks and to the staff who need it for them.

**The customer list.** Matching runs on the platform's systems, with the script from the Anthropic account team or with in-house tools that apply the rules in the script's instructions. The check sends Anthropic neither the customer list nor any name.

**Which version a customer matched.** This matters at marking time. An Organization Admin on the Claude Console's User profiles page (platform.claude.com/user-profiles) follows **Add user profile** or turns on **EFS eligible** for an existing profile. The newest entry under **Eligibility list version** is preselected, so a match against an older list means selecting that version by hand.

**The user profile ID.** It is stored with the customer record. A customer has one profile, or two when they serve Claude to customers of their own, and no profile passes to a different customer, because the mark covers only the original one. Profiles shouldn't change; where a change is needed, the limit is once in any 30-day period.

**The records behind each mark.** A mark asserts that eligibility was established as the EFS terms require and that the platform holds the required records. Anthropic might audit them.